A high-volume job that answered short questions on Claude Haiku 4.5 without thinking needs a way to stay economical on Claude Haiku 5.5, where adaptive thinking is on unless turned off. The same need applies to a job that capped thinking with a small `budget_tokens` value. Both should choose a lower level of one Messages API control: Claude Haiku 5.5 then does less thinking and may do none when a request is simple. That control is effort, and the field that carries it is `output_config.effort`.